**`block.thinking` and `block.text` in the TypeScript SDK**

`block.thinking` holds the reasoning of a `thinking` content block, and `block.text` holds the answer of a `text` content block, in a Claude API response. Because `response.content` is a discriminated union of block types, TypeScript code narrows on `block.type` before reading either property. A single loop prints the two kinds separately:

```typescript
for (const block of response.content) {
  if (block.type === "thinking") {
    console.log(block.thinking);
  } else if (block.type === "text") {
    console.log(block.text);
  }
}
```